**Bringing repository files into a project**

A technical writer keeps a Claude Desktop project on her laptop for release documentation. The style guide and API notes live in a GitHub repository, and she has been downloading them and adding them again whenever engineers make edits.

Claude Desktop v20.12914.0 (2026-12-31) added a way for users of third-party (3P) deployments to add files from a GitHub repository to a project on their computer. After she adds the files this way, "Sync now" gets the newest version, which replaces her download routine.

Two conditions depend on her organization's setup. The organization must provide the built-in GitHub connector, and the setting `projectCoordinatorEnabled` must be off. If she can't find the option, those are the two points to raise with her administrator.